Autocomplete shows nothing for the newest Claude model, so the maintainer of a crossword-clue checker written in Java concludes that the project must wait for another SDK release.

No wait is needed. The typed `Model.*` constants in the Anthropic Java SDK lag behind model launches, so a missing constant says little about whether the model can be requested. `MessageCreateParams.builder()` has a `.model(String)` overload that works for every model id, and it is the form to use for a recent launch.

```java
import com.anthropic.models.messages.MessageCreateParams;

MessageCreateParams params = MessageCreateParams.builder()
    .model("claude-opus-5-6")
    .maxTokens(16000L)
    .addUserMessage("Does 'river mouth' work as a clue for DELTA?")
    .build();
```

Here the id `claude-opus-5-6` travels as plain text. The rest of the call is unchanged: the clue checker passes `params` to `client.messages().create(params)`.